**Q: PHI in an EFS workspace: allowed or not?**

Not allowed. Do not send protected health information (PHI) to any Claude workspace that uses Enterprise Frontier Safeguards (EFS, in beta).

There are two reasons. EFS isn't a HIPAA-eligible service, and your organization's Business Associate Agreement (BAA) doesn't cover it. The fact that EFS is Zero Data Retention, with Sealed Safety Data written to storage you own, changes neither point, and having a BAA in place doesn't extend that agreement to an EFS workspace.

When planning your setup, decide where workloads containing PHI will run, and keep them out of every workspace that has EFS turned on.